Dotless names for outside hosts get one of two treatments when a Docker Compose deployment of self-hosted Claude Managed Agents is upgraded from 0.17.0 or earlier. A name such as `proxy` in an `issuer_url`, a vault credential, or a URL that an existing session uses stops resolving, but tokens and credentials depend on it, so it stays. Map it to its address under `extra_hosts` in `docker-compose.yml`, for `cma-server` and for any `cma-egress` service. Replace every other dotless name with the fully qualified name.